Once a list of target companies exists, the next questions are who makes decisions there and how to email them. In the Enrichley plugin for Claude, the first question goes to People Search, which locates decision-makers. The second goes to Email Finder, which looks up and verifies work emails, catch-all domains included, with a charge applied only when an email is verified.